**Logging where each tool call came from**

An application that records whether the model or one of its scripts requested a tool needs no extra bookkeeping on the Claude API. Each `tool_use` block states its origin. The type `direct` marks a traditional call, while `code_execution_20260120`, accompanied by a `tool_id`, marks programmatic tool calling from code running in a code execution container. This information sits in the block's `caller` field. The block below came from a script:

```json
{
  "type": "tool_use",
  "id": "toolu_xyz789",
  "name": "query_database",
  "input": { "sql": "<sql>" },
  "caller": {
    "type": "code_execution_20260120",
    "tool_id": "srvtoolu_abc123"
  }
}
```